**Our older workspaces use Anthropic-managed storage and won't run EFS. They're unaffected by our organization getting access, right?**

They can be affected. Once your organization gets access to Enterprise Frontier Safeguards (EFS, in beta) on Claude Platform on AWS, workspaces that are configured to retain data may keep copies of your API requests and responses. The storage location makes no difference: it holds for Anthropic-managed storage and for your own bucket alike.

Review which workspaces retain data before you accept the terms, because the effect can't be reversed through settings. Reconfiguring a workspace or the organization later doesn't remove copies that were already kept.